Get project details is the Compliance API endpoint (Claude Enterprise only) for checking a delete in the new projects experience when the last Delete project call did not return 200. A 200 from the delete already means the project is gone. Use a key that has the read scope and covers the project's organization. If the project comes back, it is not deleted yet. A 404 usually means it is gone, provided a read such as List projects returned it just before the delete. A 403 or any other 404 does not settle the question.